**Briefing: three performance tips for Zoom Video SDK raw capture**

The raw video capture guide for Windows in the partner-built Zoom plugin (anthropics/knowledge-work-plugins) offers three tips for code that handles raw YUV420 frames. Such code implements `IZoomVideoSDKRawDataPipeDelegate` and receives each frame as a `YUVRawDataI420*` in `onRawDataFrameReceived()`.

**Pre-allocate buffers.** An RGB copy of a frame takes width × height × 3 bytes. The guide keeps this buffer as a member of the delegate and reallocates it only when the required size changes, not on every frame.

**Process on a separate thread.** The frame class supports reference counting through `CanAddRef()`, which returns a `bool` saying whether a reference can be added, `AddRef()`, which returns `bool`, and `Release()`, which returns `int`. The callback adds a reference so the frame survives after the callback, and the processing thread releases it when done:

```cpp
void onRawDataFrameReceived(YUVRawDataI420* data) override {
    if (data->CanAddRef()) {
        data->AddRef();
        m_frameQueue.push(data);
    }
}

void ProcessingLoop() {
    while (m_running) {
        YUVRawDataI420* frame = m_frameQueue.pop();
        if (frame) {
            ProcessFrame(frame);
            frame->Release();
        }
    }
}
```

**Use a lower resolution for processing.** AI processing can subscribe to the raw data pipe at 360p while the display subscribes at 720p through the Canvas API, the SDK's rendering route that the guide describes as easier:

```cpp
pipe->subscribe(ZoomVideoSDKResolution_360P, aiDelegate);
user->GetVideoCanvas()->subscribeWithView(hwnd, aspect, ZoomVideoSDKResolution_720P);
```